**One message or two when I have a finished job and a user reply queued?**

*Messages API, async tools. Claude's turn has ended. We route between several Claude models.*

Normally one `user` message, with the late result (the follow-up `tool_result` for a call first answered as `"running"`) placed before the text. Its content blocks, in order:

```json
[
  {
    "type": "tool_result",
    "tool_use_id": "toolu_01",
    "content": "Job 12: 228 tests done. FAILED test_login"
  },
  { "type": "text", "text": "Which tests failed?" }
]
```

Claude Haiku 5.5 is the exception your router needs. That model disregards a late result more often when the user's text is in the same message. For it, send the result in a request of its own, then send the user's text after Claude's response.